A long conversation can pause many times in total without tripping the guard in Anthropic's sample Go tool loop for Claude. Imagine four `pause_turn` responses, then a `tool_use` response, then four more pauses: the count climbs to 4, drops to 0, and climbs to 4 again, so nothing fails. Six paused responses in a row would push it past 5 and end the program with `log.Fatal("turn still paused after 5 resumes")`. The variable behind this is `pauses`, raised by `pauses++` on a paused response, tested with `pauses > 5`, and reset by `pauses = 0` otherwise.